On the whiteboard at a commercial bakery, a developer lists what the deployment that links Claude to the recipe-costing service will need: tokens, outbound hosts and people to ask. She has already decided that her team will create the certificate authority (CA), and she wonders which entries that decision removes.

Her plan matches your own certificates for MCP tunnels in Claude Enterprise, and two entries come off the board. Because an Owner adds the CA in claude.ai, the tunnel stack needs no setup token and no access to `api.anthropic.com`. One credential stays: the stack still needs a connect token.

The list of people gains a name. Either an Owner or the Primary Owner has to add the CA in claude.ai, so she books time with one of them once the CA has been created.